A project file uploaded a few days after your organization added its own encryption key gets indexed for search under that key. The same holds for a chat updated at that time, since the key is in effect no later than a day after it's added. This is how search indexing works for a customer-managed encryption key (CMEK) on Claude Enterprise. One exception affects results: if the key was added before December 10, 2026, content added between key setup and that date might be missing from search until its next update.